**Which Go helper functions changed signature when one-value enums became constants for Claude API version 2026-10-21? I want a list to search for before I upgrade.**

Five beta union constructors, the functions that build one variant of a union, lose their `type_` argument in Go SDK v2:

* `BetaManagedAgentsEventParamsOfUserToolConfirmation`
* `BetaManagedAgentsEventParamsOfUserDefineOutcome`
* `BetaManagedAgentsDeploymentInitialEventParamsOfUserDefineOutcome`
* `BetaManagedAgentsMultiagentRosterEntryParamsOfBetaManagedAgentsAgents`
* `BetaManagedAgentsMultiagentRosterEntryParamsOfBetaManagedAgentsAdvisors`

Delete that argument at each call. It set a required field with only one possible value, and such fields are now constants.

The last two also change name in the latest Go SDK version, where they drop the final `s` and become `BetaManagedAgentsMultiagentRosterEntryParamsOfBetaManagedAgentsAgent` and `BetaManagedAgentsMultiagentRosterEntryParamsOfBetaManagedAgentsAdvisor`. Older v2 versions keep the `s`, so the spelling that compiles depends on the release you install.